A solutions consultant is writing an inventory of everything Claude can call in her client's Scribe account. She has already noted the document and activity tools and wants to know what remains and how many there are altogether.

Scribe MCP, the Claude marketplace listing for connecting Scribe, has 11 tools in total. Three fall outside the document and activity groups:

```
list_teams
list_team_folders
send_feedback_to_scribe
```

As their names indicate, the first two list teams and team folders, and the third sends feedback to Scribe. Scribe MCP respects existing Scribe permissions, so Claude only sees teams visible to the user. The other eight tools for her inventory are `search_documents`, `list_all_documents`, `read_document`, `show_document`, `update_document_sharing`, `search_my_activity`, `read_activity_steps` and `create_scribe_from_activity`.